**New to Claude Code here. How do I get it to make a plan before it starts coding?**

Use plan mode, where Claude investigates and proposes changes before doing the work. To open a session in it, launch with this flag:

```bash
claude --permission-mode plan
```

Inside a running session you have two more options: press `Shift+Tab`, or put `/plan` at the front of a single prompt. Those two apply unless `/plan` opens a sidebar in your session, which can happen with Claude Code v2.1.346 or later when the session starts in fullscreen mode in a terminal at least 110 columns wide. In such a session `/plan` keeps your current permission mode, so use the flag to get plan mode.